An insurance-quoting startup is setting up its agent through Claude Platform on AWS. The engineer, following notes from an older project, hunts for a key to give the worker and plans to run the agent's commands beside the worker process on one virtual machine.

Both steps need changing. When Claude Managed Agents (beta) is used through a cloud platform, a self-hosted worker authenticates with that platform's credentials. They replace the environment service key, `ANTHROPIC_ENVIRONMENT_KEY`, which otherwise authorizes polling the work queue and submitting results.

Because cloud credentials are now what the worker holds, they need protecting from the agent's tools, which run with whatever permissions their process has. The rule is the same on every cloud platform: execute tool calls in a place that can reach neither the worker's cloud credentials nor the cloud metadata server. The engineer should confirm both paths are closed before running the agent's commands there.